**A broken test script that ties with a careful reader**

Suppose a screenwriting tool asks the Claude API to flag continuity errors, such as a prop that vanishes between scenes. Its developer compares two builds on a set of mostly clean scripts, and they tie. Later it emerges that one build's runner, the code that sends each test case and collects the response, raised an error on every script.

The tie came from the grader, the code that scores responses. It labelled both "I found no continuity errors" and "nothing came back" as "none found". When an eval gives "no answer" and "negative answer" the same label, a runner that errors on every input scores identically to a system that examined each input carefully and found nothing. The fix is a grader that credits a negative only when the response asserts one, and labels empty, crashed, truncated or unparseable output differently.